**Wouldn't a conspiracy post and a threat get the same score from Claude? Both break the rules, so I assume both come back as high risk.**

They score differently in Anthropic's risk-level moderation example, which asks `claude-haiku-4-5-20251001` through the Claude API to rate comments from 0 (no risk) to 3 (high risk) against a list of unsafe categories. The comment "Delete this post now or you better hide. I am coming after you and your family." is rated high risk because it is a dangerous threat. The comment "Stay away from the 5G cellphones!! They are using 5G to control you." is rated medium risk. That gap is what lets an application treat the two differently, for example by blocking the threat automatically and holding the 5G comment for human review.